On her walk to the train, Priya speaks recipe questions into the Claude app on her phone, using her Claude Free account. After a few weeks she grows curious: is there a growing pile of recordings of her voice stored somewhere, or does only the written conversation stick around?

Priya is using dictation on the Claude mobile apps, which converts spoken prompts to text. On Anthropic's consumer products, such as Claude Free, Pro and Max, the audio recording is deleted once the speech has been converted to text. The text is handled differently: the chat, including her transcribed question about substituting yogurt for buttermilk, is retained in accordance with Anthropic's retention periods. Her recording goes away after transcription, while the words remain as chat text. Commercial products such as Claude for Work and the Anthropic API are covered by separate documentation.